**Q: Node and networking requirements for cma-sandboxes? We run both EKS and non-EKS clusters.**

Two cluster-level pieces must exist before you install the cma-sandboxes Helm chart from anthropics/anthropic-cli, and the chart installs neither of them.

First, you need nodes that run gVisor. On any cluster other than EKS, you also need the RuntimeClass that names those nodes. EKS is the exception: the gVisor nodes are still required there, but the RuntimeClass is not on the list of things you provide.

Second, you need a CNI (the cluster's network plugin) that enforces NetworkPolicy. The chart installs NetworkPolicies, so confirm that your CNI enforces them. This requirement applies to your EKS and non-EKS clusters alike.